"Who is running studies on this molecule, for which condition, and how far along are they?" A clinical operations manager at a contract research organization gets this question from his director ahead of a planning meeting.

With the AdisInsight connector added to Claude, he can find clinical trials along five dimensions: compound, sponsor, indication, phase, and status. The compound is the substance under test, the sponsor is the organization behind the study, and the indication is the condition being treated. Phase refers to the stage of testing, and status refers to where the trial currently stands.

The director's question touches all five, so the manager can search starting from the compound and look at trials by sponsor, indication, phase and status. AdisInsight is powered by Springer Nature, and its tools include `search_trials` and `get_trial`.